Claude Code v2.1.229 sent `http://127.0.0.1:PORT/callback` as the OAuth redirect URI for Model Context Protocol (MCP) servers, in place of `http://localhost:PORT/callback`. Servers that exact-match the registered redirect URI rejected the sign-in with a redirect URI mismatch. Version 2.1.231 restored the `localhost` form. Anyone still on v2.1.229 can recover by upgrading Claude Code, or by temporarily adding the `http://127.0.0.1:PORT/callback` form to the server's registered redirect URIs.